**How do I word a vendor review request so procurement gets a decision and legal can check the findings quickly?**

Two additions to your Claude Cowork prompt handle this. For procurement, ask for a "clear go or no-go" plus "required mitigations with owners." That produces a memo they can act on, rather than a list of observations someone still has to interpret. For security and legal, ask Claude to "cite the source document and section" for every finding. Citations make the memo auditable, because each finding traces back to a page in the SOC 2 report or a clause in the data processing agreement (DPA). Reviewers can then verify a point without re-reading the whole vendor packet.